# Decision guide: can your organization use Code Review?

Code Review is the Claude feature that reviews GitHub pull requests and comments on them inline. Work through these questions before you plan a rollout.

**1. Do you have a Claude organization on a Team or Enterprise plan?**
Code Review needs one. The requirement stands even when your developers reach Claude Code through Amazon Bedrock, Google Cloud's Agent Platform, or Microsoft Foundry. Access through one of those cloud providers doesn't replace the plan.

**2. Where are the repositories hosted?**
They must be on GitHub. GitHub Enterprise Server is supported, and so is GitHub Enterprise Cloud with data residency. In the data residency case, an Owner of the Claude organization follows the GitHub Enterprise Server admin setup and enters the enterprise's `ghe.com` hostname.

**3. Does an organization setting rule it out?**

| Setting or agreement | Status of Code Review |
| :- | :- |
| Zero Data Retention enabled | Not available |
| HIPAA configuration applied | Not available |
| Anthropic's Business Associate Agreement (BAA) | Not covered |
| Customer-managed encryption keys (CMEK) | Not yet available |

**4. Do you need a review without a Team or Enterprise plan?**
Run this command in a Claude Code session:

```
/code-review
```

The command works on any plan. It is a different route from the Code Review feature: you start it yourself inside your own session.

If the first two answers fit and none of the exclusions in the table applies, an Owner or Claude Ship admin of your Claude organization can set up Code Review.